**Replay contents, field by field**

A replay by the SDK thread helper resends a whole conversation on a Claude message thread (beta). Its parts are treated as follows:

| Part | Treatment |
| --- | --- |
| `cache_control` breakpoints on earlier turns | Left out |
| Top-level `cache_control`, `system`, `tools` | Sent as given |
| Newest messages | Sent as given |
| Async tools: `tool_result` with `status: "running"` | Resent as the application sent it |
| Async tools: a later block for such a call | Resent as the application sent it |

The removal of old breakpoints applies any time earlier turns go out again, including the first turn of a fork.